Yuki's MCP server for a logistics team builds some agent instructions on the fly instead of storing fixed files. She has no stable file list or hashes to publish, and she is unsure whether the catalog and the single-item lookup should describe these instructions differently.

The MCP Skills Extension (SEP-2640, created 2026-04-23) gives one answer for both. An Agent Skill whose content is generated dynamically carries this field in its entry, in place of an array of files:

```json
"resources": "dynamic"
```

The value is the same whether a host reaches the skill through `skills/list`, which enumerates the server's skills, or through `skills/get`, which returns one skill by URI. Yuki should expect a consequence on the host side: a `SKILL.md` from a `"dynamic"` entry cannot be digest-verified, although hosts MUST still compare its YAML frontmatter with the entry's `frontmatter`.